**Is there a ceiling on how many subagent threads one Claude Managed Agents session can have going? I have 60 sources to cross-check.**

Yes: a Claude Managed Agents (beta) session holds 25 child threads at once. With a roster (`subagents.predefined_agents`), where each delegate works in its own session thread, 60 sources wouldn't fit, so the agent would have to run them in batches.

A task with more pieces than those 25 threads can hold always calls for a dynamic workflow run, in which the server executes an agent-written program that works through the pieces in phases without batching. Set `multiagent` to `{"type": "multiagent_20261001", "workflows": {"type": "enabled"}}` (not accepted on Amazon Bedrock), say in the `system` prompt when to start a run, and set a session budget, since every agent in the run uses tokens.